**Checking my understanding: if a folder with brackets in its name appears after srt has wrapped a command, that command's rules won't see it as a real path. Correct?**

Correct. In Anthropic Sandbox Runtime (srt), an entry containing `*`, `?`, `[` or `]` is a pattern, and it is also read as the path it spells only if the part holding those characters exists on disk. srt looks at what exists when the command is wrapped in the sandbox, so a folder such as `[WIP] project` that is created later counts from the next command on.

Windows uses a different moment. There the check happens at `initialize()`, and a folder created afterwards counts only from the next `initialize()`.